Dreaming in Claude Managed Agents (research preview) means running a job, called a dream, that rebuilds a memory store from past session transcripts. A full workflow around it touches three call types, each matched to one beta header:

| Call type | Beta header |
| --- | --- |
| Dream endpoints | `dreaming-2026-04-21` |
| Session calls | `managed-agents-2026-04-01` |
| Memory store calls | `agent-memory-2026-07-22` |

The session header alone does not grant access to dreams.